**Three kinds of documentation in a generated data skill**

Tables, metrics and entities are the three subjects for which a generated company-specific data analysis skill has defined documentation requirements. Each gets a separate set of fields that its reference files should contain, so a table write-up follows a different list from a metric or entity write-up. These lists make up the Reference File Standards of data-context-extractor, a meta-skill (one that produces other skills) in the data plugin of Anthropic's anthropics/knowledge-work-plugins repository.